Months of prototyping a weather-data visualizer have left a developer's account cluttered with test datasets uploaded for agent sessions. Every unfiltered file listing now returns a long run of obsolete uploads, and he hides them with a hand-kept ignore list. The Files API, which manages files for Managed Agents session resources, includes a Delete operation that removes them.

A deletion is `DELETE /v1/files/{id}` over HTTP. In the TypeScript SDK, the beta method takes the file ID:

```ts
await client.beta.files.delete(id);
```

The call addresses a single file, so his cleanup script invokes it once for each ID on the ignore list. Before deleting a dataset he is unsure about, he can check its record with `client.beta.files.retrieveMetadata(id)`, which sends `GET` to the same `/v1/files/{id}` path. The HTTP method is what separates reading metadata from deleting.